Converting words accurately from one language to another is often not enough to communicate well, because awareness of the reader's culture and region matters too. Developers building multilingual applications on Claude Platform are therefore advised to consider cultural context as a best practice. Output quality in other languages also benefits from ordinary prompting techniques that are not specific to language, which Anthropic covers in its general guidance on prompt engineering for Claude.